**Q: If I set `amount` to null for one of our Enterprise users, they're completely uncapped, aren't they?**

Not necessarily. In the Claude API's beta Set Spend Limit method (`POST /v1/organizations/spend_limits`), `null` creates an explicit no-limit override for that scope and that `period` only. Each period resolves independently, so caps for the other periods still apply. The body below lifts the member's daily limit, while any weekly or monthly cap stays in force:

```json
{
  "amount": null,
  "scope": {
    "type": "user",
    "user_id": "user_01WxYzAbCdEfGhJkMnPqRsTu"
  },
  "period": "daily"
}
```

The `user` scope is the one Claude Enterprise organizations set. A Claude Console organization's `organization` and `workspace` limits always carry an amount, so this override isn't for them.